**Q: I told Claude Code to "make it faster" and wasn't happy with the outcome. How do I phrase that better?**

Replace the vague term with specific technical language. Anthropic's guide on scaling agentic coding uses this very phrase as its example, suggesting "optimize the database query to reduce response time from 2 seconds to under 500ms" or "implement caching to reduce API calls" in its place. The guide also recommends showing Claude Code what success looks like through concrete examples and constraints. Prompts such as "Follow this existing API pattern [paste code]" or "Use this coding style [share style guide]" give clearer direction than abstract requirements, it says.